An HTTP 400 or 422 refusal of the tool search beta does not end the request in Claude Desktop on third-party (3P) deployments, because Claude tries again with tool search left out. Tool search means loading MCP tool definitions only when they are needed. The beta that gets sent depends on the provider: Foundry receives `advanced-tool-use-2025-11-20`, and other connections receive `tool-search-tool-2025-10-19`. The configuration key for this feature is `toolSearchEnabled`.